# On-call runbook: 400s that mention a thinking type

Use this when Claude API requests start failing after a model or `thinking` change. Match the logged message, then apply the action.

**Message A**

```text
To turn thinking off on this model, send "thinking": {"type": "between_tools"} instead of {"type": "disabled"}. The model does not think before responding. The short updates it writes between tool calls come back as thinking blocks.
```

Claude Sonnet 5.5 received `{"type": "disabled"}`. Change the type to `between_tools` and confirm that effort is `high` or lower.

**Message B**

```text
"thinking.type.between_tools" is not supported for this model.
```

The `between_tools` type reached a model other than Claude Sonnet 5.5. Replace it with a type that the receiving model accepts. On Claude Sonnet 5.6 the text doesn't end there: it goes on to recommend `"thinking.type.adaptive"` and `"output_config.effort"` set to `"low"`, as in Message C.

**Message C**

```text
"thinking.type.disabled" is not supported for this model. Use "thinking.type.adaptive" and to minimize thinking, set "output_config.effort" to "low".
```

The model always thinks. Swapping to `between_tools` won't help, because the same message returns with that name substituted. Remove `thinking` and lower effort, or route to a model that can turn thinking off.

**Any message that suggests "enable thinking"**

Read the phrase as adaptive thinking. Either delete the `thinking` parameter or send the following:

```json
{"thinking": {"type": "adaptive"}}
```

Record the model name beside each alert, since the valid thinking type depends on it.